Kofi, a release manager, has watched his team's ported service reach the point where it behaves like the original. He asks how the items flagged during the port get dealt with, and how each later change will be proved.

Anthropic's Claude Code Migration Kit handles this in a final phase of its `code-migration` skill. After the done-gate for Step 6 (match behavior) passes with both counts documented, as the kit's README specifies for Step 6, Claude runs `prompts/06-post-parity.md`. The work has three parts:

1. Collect the port markers.
2. Classify them as fix-now or document-and-close.
3. Ship each fix as its own flagged change, proved by a parity re-run.

This phase ends at its own gate, consistent with the kit's standing rule that sign-off gates end workflows.